**Local file or hosted image: choosing how to send it to Claude**

Where a picture lives is a good guide to how it should reach the Claude Messages API. A file on the caller's disk can be encoded and embedded in the request, which is the `"type": "base64"` form of the image block's `source`. A picture already published on the web can be referenced by address, using `"type": "url"` in the same `source` object. The outer block keeps `"type": "image"` either way. This Python example shows the hosted case:

```python
block = {"type": "image", "source": {"type": "url", "url": "https://example.com/image.png"}}
```